No flag on a memory version says that it is the latest. To find the version holding a memory's current content, compare each version's ID (`memver_...`) against the version ID that the memory itself reports. With the Anthropic Terraform provider, that reported value is `memory_version_id`, a read-only string on `anthropic_beta_bedrock_memory`, the resource for a text document inside a memory store.